**Q: I've been playing with fakechat in Claude Code and got curious. What can the session do on its side? Can it only post new messages, or can it also fix one it already sent?**

It can do both. The fakechat plugin, a browser UI for testing the channel contract with a Claude Code session, provides two tools.

The first is `reply`, which sends a message to the browser UI. It takes `text`, and optionally `reply_to` and `files`. The second is `edit_message`, which edits a previously sent message in place. A correction can therefore change the message that is already in the thread instead of arriving as another reply.